A paralegal at a small firm is about to open a file for a new client and wants to gather everything beforehand so the setup takes one sitting.

The firm uses the litigation-legal plugin from Anthropic's claude-for-legal repository, where `/litigation-legal:matter-workspace new <slug>` creates a separate workspace for one matter, the slug being its short lowercase name. The command runs an intake interview with seven items:

1. Client: the party represented, or the internal business unit if in-house.
2. Counterparty: the other side, which may be several parties.
3. Matter type.
4. Confidentiality level.
5. Key facts, in 2–5 sentences covering what the matter is about, who the stakeholders are and what is at stake.
6. Matter-specific overrides to the practice playbook.
7. Related matters, given as the slugs of any connected matters.

The answers go into the matter's `matter.md` file.